**Q: Must a customer appear on Anthropic's eligibility list before we're allowed to mark them for Enterprise Frontier Safeguards?**

Not always. A platform can mark a customer as eligible for Enterprise Frontier Safeguards (EFS) without the list when three things are all true:

- Anthropic approved the platform's eligibility criteria in writing.
- The customer meets those criteria.
- The customer has a direct agreement with the platform.

Criteria that you drafted internally don't qualify until Anthropic has approved them in writing. When you apply approved criteria, record the criteria, the date, and the result. For a customer who doesn't meet them, also check Anthropic's eligibility list.